Marek, a physics student on Linux, types `claude-science serve` and the shell answers `command not found`. He has been getting around it by typing the full path, `~/.local/bin/claude-science`, every time.

On Linux, the command for the Claude Science desktop app installs to `~/.local/bin`, and `command not found` means that folder isn't on his PATH, the list of folders the shell searches for commands. The fix has two parts: add `~/.local/bin` to PATH in his shell profile, then open a new terminal. After that, plain `claude-science` works without the full path. The command belongs to the old desktop app, which has closed. Access ended on December 16, 2026 (January 8, 2027 for Enterprise), and Claude Science is now in Claude.